**After creating a geo-pinned Managed Agents agent in Python, do I need a second call to confirm the pin was saved?**

No, the create response already carries it in the agent's `model` object. This Python SDK call for Claude Managed Agents (beta) pins a `claude-opus-5-6` agent to US inference and reads the value straight back:

```python
agent = client.beta.agents.create(
    name="Geo-pinned assistant",
    model={
        "id": "claude-opus-5-6",
        "inference_geo": "us",
    },
    system="You are a helpful assistant.",
)

print(f"Inference geo: {agent.model.inference_geo}")
```

The pin isn't permanent. To change or clear it later, update the agent's `model` object: send a different `inference_geo` to change it, or supply `model` without `inference_geo` to clear it.